**Decision guide: submit a change to claude-desktop-buddy, or fork it?**

Anthropic's GitHub repository anthropics/claude-desktop-buddy contains firmware for an ESP32 desk pet that talks to Claude over BLE (Bluetooth Low Energy), along with `REFERENCE.md`, the document that describes the protocol. Its CONTRIBUTING.md sorts proposed changes into those the maintainers will take and those they won't. These questions place a change in one group or the other.

1. **Does the change correct `REFERENCE.md`?** If the protocol docs are wrong or unclear, the maintainers will take a correction.
2. **Does it fix a bug that stops the reference from working as a reference?** CONTRIBUTING.md spells out what that means: the firmware "doesn't pair, doesn't render, crashes on boot." Fixes for such bugs are accepted.
3. **Does it add something?** New features, new pets and new screens are not taken.
4. **Does it move the firmware to another board?** Ports are not taken, and CONTRIBUTING.md says to fork instead.
5. **Does it reorganize or update existing code?** Refactors, style changes and dependency bumps are all on the list of changes the maintainers won't take.
6. **Is the category still unclear?** According to CONTRIBUTING.md, a change that is hard to place likely belongs in the second bucket, the one that won't be accepted.

For work that falls outside the first two questions, the maintainers point to a fork, meaning a developer's own copy of the repository. "The best contribution is a fork," the file says, and it adds that they would rather people build the device they want than bend this one into it.